On her first day with a company laptop, a data engineer finds that Claude Code can't read any web page at all, whichever site she names.

When every fetch fails, the WebFetch tool itself may be unavailable. She runs `/status` in a terminal or VS Code session and reads two lines:

* `Organization configuration`: if it lists `HIPAA`, WebFetch is off.
* `Organization policy`: if it reports that the policy didn't load and names web fetch, she follows whatever fix that line names.

In her case the second line reports a policy that didn't load. She doesn't need to restart Claude Code after applying the fix, because WebFetch becomes available again once a policy that allows it loads. If neither line had shown anything, the next places to look would be a `WebFetch` deny rule in a settings file and the `CLAUDE_CODE_DISABLE_WEB_FETCH` variable.